A school district's network technician blocks outbound traffic by default and wants the minimum set of domains to open before office staff try Claude in Word and PowerPoint. For the Claude for M365 add-in, that always-required set depends on the configuration.

When users sign in with Claude accounts and inference goes to the Anthropic API (1P), he opens:

```
pivot.claude.ai
claude.ai
hcaptcha.com
*.hcaptcha.com
assets-proxy.anthropic.com
api.anthropic.com
appsforoffice.microsoft.com
ajax.aspnetcdn.com
```

When users sign in with Microsoft Entra ID and inference goes to an LLM gateway, Amazon Bedrock, Vertex AI, or Microsoft Foundry (3P), he opens:

```
pivot.claude.ai
claude.ai/api/
appsforoffice.microsoft.com
ajax.aspnetcdn.com
login.microsoftonline.com
```

Each list is only the baseline. Outlook, connectors, and, in 3P, the chosen provider's endpoints add conditional domains on top of it.